An undefined `stream` variable in a Zoom Video SDK for Web app can be the result of asking for the media stream before the session join has completed. The fix is to await `client.join()` first and request the stream afterward:

```javascript
// WRONG
const stream = client.getMediaStream();  // undefined!
await client.join(...);

// CORRECT
await client.join(...);
const stream = client.getMediaStream();  // Works
```

The method with this ordering requirement is `client.getMediaStream()`.